"Our error graph keeps climbing the longer a customer stays in chat," says a developer of an insurance-quote assistant on Claude Fable 5.2. Her graph adds one point for every response reporting lost reasoning, so long sessions look like disasters.

The graph uses the wrong unit for preserved thinking, the Claude API check that ties each `thinking` block to the system prompt, tools and messages that preceded it. With `drop_block` set, the API discards mismatched blocks and lists them in the response's `input_transformations`. A block that fails once fails again on every later request that replays it, so one stale block is reported repeatedly and longer chats inflate the total.

She should count new dropped blocks per conversation. Each block counts the first time it appears, and its repeats on later responses add nothing.